# `ANTHROPIC_BASE_URL` and 401 errors from an LLM gateway

`ANTHROPIC_BASE_URL` can point Claude Code at an LLM gateway, and that changes how to read a 401 error. The text after `401` is then the gateway's message rather than Anthropic's, so the usual meaning of `Invalid authentication credentials`, a rejected account or organization, can't be assumed. Running `/login` doesn't change the message. The fix is to correct the credential that the gateway expects.